**Q: Slackbot on Sonnet 5.5 vs. Sonnet 5. Better without rewriting prompts, right?**

Right, according to the customer testimonial about Slackbot on Anthropic's Claude Platform page. The customer said that without changing any of its prompts, Claude Sonnet 5.5 did better than Sonnet 5 on almost all of its offline Slackbot evals (its evaluation tests). The claim covers almost all of the evals, not every one. Sonnet 5.5 also got there in fewer steps and with about 14% fewer output tokens. The speaker added that quality and speed matter most when someone gives Slackbot a task, and that Sonnet 5.5 lets Slackbot "deliver better outcomes for users, faster."